A project manager sees that one designed binder has the highest interface confidence score in the panel and proposes telling the board that it will bind most tightly.

That claim is not supported. According to the thresholds reference of Anthropic's binder-gauntlet skill, confidence filters such as ipTM (also written i_pTM) are pass/fail enrichers: they help separate binders from non-binders, and they do not predict affinity. Citing the BindCraft paper (Pacesa et al., Nature 2025), the reference quotes that ipTM "does not correlate with the interaction affinity".

A public competition points the same way. The organisers of the Adaptyv EGFR competition analysed round 2 and found no significant correlation between measured KD, the dissociation constant, and any ranking metric, namely ipTM, iPAE and ESM2 pseudo-log-likelihood. The top score makes a case for testing the design, not for ranking its affinity.